Looking up an organization invite on the Claude API from the command line involves the invite's ID and a credential. The ID goes at the end of the URL, and the credential travels as a bearer token in the `Authorization` header, read below from the shell variable `$ANTHROPIC_API_KEY`.

```bash
curl https://api.anthropic.com/v1/organizations/invites/$INVITE_ID \
    -H 'anthropic-version: 2026-10-21' \
    -H "Authorization: Bearer $ANTHROPIC_API_KEY"
```

This curl command, which also sends the optional `anthropic-version` header, calls the Get Invite endpoint.